**File data going up and coming down on Claude Platform**

Sending a file to Claude Platform takes a `POST` to `/v1/files`. Pulling a file's content back takes a `GET` to `/v1/files/{file_id}/content`, with the file's ID filled in. Leaving off the `/content` suffix changes the result to metadata, so the suffix matters. In the Claude Files API, which requires no `anthropic-beta` header now that it has left beta, the outbound call is named UploadFile and the inbound one DownloadFile.